A Zoom Scribe batch job, the transcription mode advised for large uploads or longer media, can be accepted and still never produce outputs. The Scribe troubleshooting guide in the partner-built Zoom plugin (anthropics/knowledge-work-plugins) lists four likely causes: an S3 URI/auth mismatch, expired STS credentials, an output layout/URI mismatch, or an unreachable webhook endpoint if the app relies on callbacks. It says to check the `/jobs/{jobId}` summary, `/jobs/{jobId}/files` and cloud storage permissions.